**Sending MCP servers through managed settings**

Administrators who want to distribute MCP servers to Claude Code users by way of managed settings have a setting for the job, with one trade-off: it gives no exclusive control, so users keep their own servers. That setting is `managedMcpServers`. Exclusive control belongs to `managed-mcp.json`, which server-managed settings cannot carry because it exists as a separate, standalone file.